**Q: Can someone post the smallest complete PHP program that sends Claude a message?**

This is a minimal program with the Anthropic SDK for PHP:

```php
<?php

use Anthropic\Client;
use Anthropic\Messages\Model;

$client = new Client(
  apiKey: getenv('ANTHROPIC_API_KEY') ?: 'my-anthropic-api-key'
);

$message = $client->messages->create(
  maxTokens: 1024,
  messages: [['role' => 'user', 'content' => 'Hello, Claude']],
  model: Model::CLAUDE_OPUS_5_6,
);

var_dump($message->content);
```

It builds a client with the key from the `ANTHROPIC_API_KEY` environment variable, sends one user message to the model named by `Model::CLAUDE_OPUS_5_6` with `maxTokens` set to 1024, and dumps the reply's `content`. Before running it, install the SDK with `composer require "anthropic-ai/sdk:^1.25.0"`. You also need PHP 8.1.0 or later and a PSR-18 HTTP client such as Guzzle.